# Questions and answers: the organization webhook endpoint object

Organization webhooks are a beta feature of the Claude API. You register endpoints, which are URLs that receive events about your organization, through the Admin API under `/v1/organizations/webhooks`.

```json
{
  "id": "wep_011CZkZDf8HnUq2mTxRbVn4s",
  "url": "https://example.com/anthropic-webhooks",
  "name": "Bucket health",
  "description": "",
  "enabled_events": ["external_storage.failed"],
  "state": "enabled",
  "disabled_reason": "",
  "created_at": "2026-10-20T19:00:00Z",
  "updated_at": "2026-10-20T19:00:00Z"
}
```

**Which values come from Anthropic?** It assigns the `wep_`-prefixed `id`, the creation time in `created_at`, and the time of the last change in `updated_at`.

**What do I choose?** You supply the `url` and the event type strings in `enabled_events`, with one or more required at creation. A `name` and a `description` are yours to add or skip.

**How can I tell that an endpoint is off?** Its `state` reads `disabled` instead of `enabled`. If Anthropic turned it off, `disabled_reason` explains why; in other cases that field is empty.

**Why is there no `signing_secret` above?** The secret, which starts with `whsec_` and is used to verify event signatures, is generated along with the endpoint. Just two responses carry it: the one that creates the endpoint and the one that replaces the secret. Keep your copy somewhere secure.

**Does disabling an endpoint free a slot?** It doesn't. The ceiling is 32 organization webhook endpoints per organization, and disabled ones are included in the count.

**Can an enabled endpoint still miss events?** Yes, and either storage event can be lost. A handler might see `external_storage.failed` twice running, or, if subscribed to it, `external_storage.recovered` without an earlier failure event.